A gateway set in `ANTHROPIC_BASE_URL` can get in the way of model discovery on a self-hosted Claude Managed Agents server that uses the `anthropic` inference provider. That provider normally finds a model newer than the server's release in the model list, but the gateway might not serve the list. Saving an agent with the newer model then fails with `model is not supported`. Adding a model entry lets the server use the model without the list.